A Postgres role without DDL rights on its schema, meaning rights to define database objects there, stops the Claude apps gateway from booting, and the gateway exits with a permission error. Read the wording of the error before changing anything. The text `must be owner of table` calls for making the role the owner of the gateway's tables in addition to the standard fix. That standard fix is granting the role `CREATE` on the gateway's schema.